**Decision guide: is this machine ready for the OpenShell quickstart?**

These questions determine whether a host can run the Claude Managed Agents quickstart, from anthropics/claude-quickstarts, that uses NVIDIA OpenShell as a self-hosted sandbox for an agent's tool calls.

**Are the basic tools recent enough?** Every host needs Docker at version 28 or later, `jq` at 1.6 or later, and the `ant` CLI at 2.0 or later. Running `ant auth status` must also show a login. Resolve any gap before moving on, since the walkthrough asks that each step be finished before the next one starts.

**Is the host a Mac?** It qualifies only with Apple silicon and Docker Desktop. Two Docker Desktop settings matter: host networking must be on, and Enhanced Container Isolation must be off.

**Is the host Linux?** Run `uname -r` and look for kernel 6.2 or later. The Landlock kernel feature is required as well, and the host check does not test for it up front.

**Which OpenShell release is present?** Run `openshell --version` and choose by the result:

- If it prints `0.1.x`, skip the install.
- If it prints `0.0.x`, that release will not work, because its CLI is different. Install the release below.
- If OpenShell is absent, install it too.

```sh
curl -LsSf https://raw.githubusercontent.com/NVIDIA/OpenShell/v0.1.2/install.sh | OPENSHELL_VERSION=v0.1.2 sh
```

After the install, `openshell --version` should print `openshell 0.1.2`. When Claude is guiding the setup through the quickstart's `openshell-sandbox` skill, it is told to ask the user before running this installer.

**Is something still unclear?** OpenShell publishes a support matrix at https://docs.nvidia.com/openshell/latest/about/support-matrix.